**`read_resource` in a Python MCP client**

`read_resource` is the async function that a Python Model Context Protocol (MCP) client implements to read a resource, which is data an MCP server exposes for prompts. It takes the resource URI as a string.

```python
async def read_resource(self, uri: str) -> Any:
    result = await self.session().read_resource(AnyUrl(uri))
    resource = result.contents[0]
```

The function wraps the URI in pydantic's `AnyUrl` and calls the MCP session's own `read_resource` method. It then takes the first item of `result.contents` as the resource to process.